A drone-mapping company already has a small state machine that tracks whether a survey agent's session is busy, waiting, retrying, or over. Now the developer needs the same tracking for individual threads and expects to design it from scratch.

Claude Managed Agents (beta) mirrors its four session status events at thread level, so the design carries over:

| State | Session | Thread |
| --- | --- | --- |
| Busy | `session.status_running` | `session.thread_status_running` |
| Waiting for input | `session.status_idle` | `session.thread_status_idle` |
| Retrying | `session.status_rescheduled` | `session.thread_status_rescheduled` |
| Over | `session.status_terminated` | `session.thread_status_terminated` |

Both idle events include a `stop_reason`, spelled `stopReason` in Java and PHP and `StopReason` in C# and Go. Both rescheduled events mean that a transient error occurred and the retry is automatic. The thread names also begin with `session.`, so a filter needs the full `session.thread_status_` prefix to pick them out.